# Worked example: answering custom tool calls in Python

A Claude Managed Agents session (beta) can pause when the agent calls a custom tool, which is a tool your own system runs, or when a call needs confirmation under a permission policy. Tool calls reach the stream as `agent.custom_tool_use`, `agent.tool_use` or `agent.mcp_tool_use` events. This Python SDK example handles the first kind. `call_tool` and `approved_by_user` are your own functions.

```python
def send(event):
    client.beta.sessions.events.send(session.id, events=[event])

def send_result(event):
    send({
        "type": "user.custom_tool_result",
        "custom_tool_use_id": event.id,
        "content": [{"type": "text", "text": call_tool(event.name, event.input)}],
    })

with client.beta.sessions.events.stream(session.id) as stream:
    for event in stream:
        match event.type:
            case "agent.custom_tool_use":
                match event.evaluated_permission:
                    case "allow":
                        send_result(event)
                    case "ask":
                        approved = approved_by_user(event.name, event.input)
                        send({
                            "type": "user.tool_confirmation",
                            "tool_use_id": event.id,
                            "result": "allow" if approved else "deny",
                        })
                        if approved:
                            send_result(event)
            case "session.status_idle" if event.stop_reason.type != "requires_action":
                break
```

The `agent.custom_tool_use` event supplies the tool's name, its input and `evaluated_permission`. On `"allow"`, the tool runs at once, and its result goes back with the event's ID in `custom_tool_use_id`. On `"ask"`, a `user.tool_confirmation` goes first, and the tool runs only after approval. A denied call gets no result from the client, since the server answers it.

Results are sent without waiting for `session.status_idle`. In a session without async tools, an idle event with a `requires_action` stop reason still follows for the call, and the loop ignores it. Any other stop reason ends the loop.

This version does not cope with dropped streams or restarts, and it does not answer confirmations for built-in or MCP tools.